**Q: Where's the button to agree to the Enterprise Frontier Safeguards terms? Using Claude Models on Google Cloud (Anthropic managed).**

It's on the Programs page of the Claude Console, at https://platform.claude.com/settings/programs. Find the **Enterprise Frontier Safeguards** card and click **Accept terms**. Some organizations won't see that button on the card. In that case, click **Open Verification Portal** on the same Programs page, then click **Accept terms** inside the portal. The Verification Portal may first have you confirm the program requirements. On this platform, open the Claude Console from the Google Cloud console before following the link, because the link opens in whichever Anthropic organization your browser is signed in to. Enterprise Frontier Safeguards is in beta.